Dana's claims-queue agent calls a precedent search early, and the giant result then rides along through every later request to the Claude API. All the agent needs from it is a row count and a median payout.

She can run the search once in a subagent, a separate nested messages loop with its own context that returns one line. That line goes into the opening message of the orchestrator, the main loop, so the orchestrator never calls the bulky tool itself. In Python, with `extract` holding the subagent's one-line answer:

```python
opener = f"Precedents (from subagent): {extract}"
messages = [{"role": "user", "content": opener}]
```

The ledger never enters the orchestrator's context, which stays small. The subagent shares no cache with the orchestrator, so this pays off when the tool result is large relative to the orchestrator's cached prompt.